**`is_error` for an unrecognized reference**

`is_error: true` with explanatory text is the right answer when Claude's browser use tool (`browser_toolset_20260801`) cites an element reference that your executor no longer recognizes. The Claude API has no way to detect stale or unknown references, so reporting them falls to your application.

```json
{
  "type": "tool_result",
  "tool_use_id": "toolu_01D7FLrfh4GYq7yT1ULFeyMV",
  "toolset_name": "browser",
  "is_error": true,
  "content": "Error: ref_3 is stale or not found on the current page. Re-read the page to get fresh references."
}
```

After receiving such a result, a supported model like `claude-opus-5` reads the page again.